**Q: Our team mostly uses Fusion in the browser. I'm guessing design-space-explore won't work with that?**

You're right. The Fusion connector used by the `design-space-explore` skill, part of the Claude for Manufacturing plugin, cannot work at all if the customer uses Autodesk Fusion's web client or if Fusion isn't open. The connector acts on the document open in the desktop app, and there is no server-side fetch path for reaching the model another way. In these situations the skill tells Claude to detect the problem and say plainly that it cannot generate variants. It names exactly what is needed: Fusion desktop with the document open.